**Permissions and revision history in Millentic**

The Millentic connector, which brings a company's business data into Claude, comes with two statements about control in its Claude marketplace listing. The first is that every change follows the permissions of the user's account. The second is that resources keep a full revision history. The listing's wording is: "Every change follows your account’s permissions, and resources keep a full revision history."